The `skills/` directory in Agent Battle, Anthropic's 45-minute workshop on Claude Managed Agents in the `anthropics/cwc-workshops` repository, holds a mining skill. The skill is opt-in, and the workshop README describes it as "a lever." Skills are one of the four parts of the agent that a participant configures, alongside the model, the system prompt and MCP tools.